The official Excalidraw MCP app lets a user ask Claude to create hand-drawn style diagrams using Excalidraw. Its Claude marketplace listing names two features that come with those diagrams. One is smooth viewport camera control, meaning control over which part of the drawing is in view. The other is interactive fullscreen editing of the diagram.